A developer who writes raw HTTP requests to the Claude API has to state, on each request, which API version is being used. With an Anthropic client SDK this step happens automatically. Without one, the version goes into a required header named `anthropic-version`, with a date-style value such as `2026-10-21`:

```
anthropic-version: 2026-10-21
```